The audit of a theatre box-office chatbot's eval came back clean, and the team building it on the Claude API wants to freeze the scored test set and stop thinking about it.

Anthropic's eval health checklist names two practices worth suggesting regardless of what an audit finds, so they apply to a clean result too. The first is to maintain the eval as a living suite: new production failure modes become cases, saturated items are hardened, and the judge that scores answers is re-calibrated when it drifts. The second is a periodic review in which a strong model reads the cases, the rubric and a few graded transcripts and is asked where a reasonable person would disagree with the label. The auditor reports that nothing is wrong with the box-office eval and recommends both practices in the same note.